A math expression parser, or another safer alternative, is what production code should use to evaluate arithmetic strings sent to a tool. Python's `eval` with restricted builtins is a demonstration shortcut in the Claude Cookbook "Tool evaluation" notebook (September 10, 2025), and it needs replacing before real deployment. The shortcut, `eval(expression, {"__builtins__": {}}, {})`, appears in the notebook's `calculator` function, which takes one string and returns one string.

```python
def calculator(expression: str) -> str:
    """A basic calculator that performs arithmetic operations."""
    try:
        result = eval(expression, {"__builtins__": {}}, {})  # noqa: S307
        return str(result)
    except Exception as e:
        return f"Error: {str(e)}"
```